**Briefing: what to keep from a clinical-note-extract run**

This briefing is for teams that use clinical-note-extract, the skill in the healthcare plugin of Anthropic's anthropics/healthcare GitHub repository that pulls structured variables out of clinical notes. A run ends with a review table for a clinical reviewer, and the skill gives Claude instructions about two kinds of output.

**The files.** The skill directs Claude to offer to write two things, `records.json` and the review. The proposed destination is `~/.claude/data/healthcare/clinical-note-extract/<run-id>/`, and the user may name a different path instead.

**The reviewer's decisions.** The review table has a span column, which holds verbatim text from the note. That column is what allows a reviewer to accept or reject a row without going back to read the note again. In the skill's sample, the code J44.1 for `primary_dx_icd10` appears beside the span "COPD with acute exacerbation", so the reviewer has the value and its supporting words in the same row.

The instruction about these decisions has a condition. It applies when the skill is running inside a pipeline that captures accept/reject. In that case, the skill says that "those decisions are the gold labels for evaluating and improving this skill", and it tells Claude to preserve them. A gold label here is a reviewer's verdict on a row, used as the reference for judging the extraction.